A label like "Helper" with an empty blurb gives a coordinator agent little to go on when it selects a subagent. In Claude Managed Agents multiagent sessions (beta), that selection is made from each roster entry's `name` and `description`, so the text should state the agent's strength and the inputs it expects. This Python SDK call does both:

```python
test_writer = client.beta.agents.create(
    name="Test writer",
    description="Writes and runs tests. Give it the module path, the behavior to pin down, and the test command; it adds test files, runs them, and reports results with output.",
    model="claude-sonnet-5-6",
    system="Write focused tests for the behavior you are given and report pass/fail.",
)
```